The Snowflake SQL API v2 has three endpoints in total, according to the snowflake-api skill's reference in Anthropic's claude-tag-plugins repository. One submits a statement, one polls its status or fetches its results, and one cancels it:

```
POST /api/v2/statements
GET  /api/v2/statements/{handle}
POST /api/v2/statements/{handle}/cancel
```

Catalog browsing, warehouse management and user management have no endpoints of their own. They are done by submitting `SHOW`, `DESCRIBE`, `INFORMATION_SCHEMA` and `ACCOUNT_USAGE` queries through the first endpoint.